**Claude in Central America: which countries?**

Six of them. You can access Claude from Belize, Costa Rica, El Salvador, Guatemala, Honduras and Panama. Each of these Central American countries is named among the supported locations in the Claude Help Center article "Where can I access Claude?". If you are heading overland through the region, Mexico to the north and Colombia to the south are supported locations as well. Availability is listed country by country, not for the region as a whole, so check each destination by its own name.